A litigator who asks "what happened when", or says "chron from the production", wants a timeline drawn from a production or a matter file. Meeting that request takes three operations: pulling dated events out of the declared document sources and any uploads, de-duplicating them, and tagging their significance against the theory of the matter. In Anthropic's anthropics/claude-for-legal repository on GitHub, that work is assigned to the chronology skill of the litigation-legal plugin, which can either create a new chronology or update one that already exists.